Readiness to begin an AI-native software development lifecycle requires six conditions to hold for at least one team, according to Anthropic's authors. That team works with Claude Code weekly on real tasks, its codebase and ticket systems can be read and checked by agents, and its session telemetry goes to an already monitored system. Agents have limits on their reach, the technical setup is in place, and a directly responsible individual (DRI) or a specific team owns the rollout while a senior leader champions it. These are the prerequisites to Step 1 in "The path to an AI-native SDLC" (December 17, 2026).